"One cent per lookup" is how the owner of a car-buying advice service budgeted his chat feature. Real conversations cost more, especially the long ones where a buyer compares several vehicles and keeps asking follow-ups.

His cent is only the usage fee: on the Claude API, the web search tool costs $10 USD per 1,000 searches. The content that a search generates is billed as well, at the model's standard token rates. Search results count as input tokens at two points. They count while Claude keeps searching within the same turn, and they count again in later turns of the conversation.

A corrected budget has two lines, one for the number of searches and one for tokens. He can check them against each response's `usage`, which reports `web_search_requests` under `server_tool_use` next to fields such as `input_tokens`.